A sentence like "The world's leading provider of financial data and analytics." describes what a company is and reads like a press release, so it tells a corporate development team little about why to buy. What that team needs is a single sentence, drawn from the data and written neutrally, on what an acquirer would get from the target. The S&P Global tear-sheet skill gives this sentence its own header field, Strategic Relevance, which is unique to the Corp Dev tear sheet, and cites that marketing line as its bad example.